**As our IAM admin, I've been asked to set up a role that generates short-term API keys for Claude Platform on AWS. What must its policy allow?**

The principal whose AWS credentials generate the short-term key (a time-limited bearer token) needs the permissions for API key authentication. That means everything a principal signing with SigV4 needs, plus one action for bearer tokens:

- `aws-external-anthropic:CallWithBearerToken`, which allows API key authentication
- `sts:GetWebIdentityToken`
- `sts:TagGetWebIdentityToken`
- the same API permissions as a SigV4 caller, such as `aws-external-anthropic:CreateInference` on your workspace

Attach them to the generating role, even when a different process sends the requests. If you see a 403 `permission_error` that names either STS action, grant both STS actions to the IAM principal named in the error message.